`review-pr-ci`, a slash command in the anthropics/claude-cookbooks repository, organizes an automated pull request (PR) review into four steps. Step 1 is "Gather PR context", which fetches the PR's details and diff. Step 2 is "Review the code changes", handled by a code-reviewer agent. Step 3 is "Determine review outcome", a choice among approving, requesting changes and commenting. Step 4 is "Post the review", which sends the result to GitHub.